**The Leadfeeder plugin is just a bundle of skills, correct? I assume the link to my data isn't part of it.**

That assumption is mistaken. Alongside its six skills, the Leadfeeder plugin for Claude also includes the Leadfeeder connector, which is the component that gives Claude access to your Leadfeeder data. The two parts play different roles. The skills (Getting Started, Daily Visitor Brief, Visitor Company Brief, Find My Buyer, Outreach Companion and Add to Pipeline) handle particular jobs such as briefing you on visitors or finding contacts. The connector supplies the access to your data. After installing the plugin, you sign in with your own Leadfeeder account.